1,024 hooks and 16,384 matcher characters: these are the most that the skills from a single source may register during one Claude Code session. A repo counts as one source, your own folder as another, and a plugin as another. Claude Code 2.1.304, released on October 19, 2026, set these two numbers as the cap on skill hooks.